Consider an agent that calls a tool, gets a user message containing only `tool_result` blocks, and carries on. That message extends the current turn. Later the person sends "Now summarize it," which opens a new turn, as any user message that is not purely tool results does. If the request ends there and the `thinking_turns` value is 1, no earlier assistant turn keeps its thinking. These rules govern `clear_thinking_20251015`, the thinking block clearing strategy in the Claude API's context editing beta (header `context-management-2025-06-27`).